The `desktop` block of a managed policy in the Claude apps gateway's `gateway.yaml` sets Claude Desktop settings directly, and the gateway checks it at boot. Boot fails if the block holds a recognized key whose value Claude Desktop would reject or silently drop, such as an empty value. It also fails on a legacy alias of a current key, and on any key the gateway computes itself. The computed keys cover the inference connection, the model list, and the OTLP relay, which you configure through `upstreams`, `models`, and `forward_to` in the `telemetry` section.